**How to check a /deposition-prep outline before the deposition**

An outline produced by the `/deposition-prep` skill, part of the litigation-legal plugin in Anthropic's claude-for-legal repository, comes with flags and notices that tell the reviewing attorney what still needs work.

1. **Search for the three inline markers.** `[VERIFY: factual assertion]` flags any fact not confirmed against the record. `[UNCERTAIN: legal proposition]` flags any legal point, such as a rule, deadline or scope-of-questioning limit, not confirmed against current authority. `[CITE NEEDED: specific cite]` shows that a record or authority cite is pending.

2. **Confirm the rules field.** The "Applicable deposition rules" line near the top names FRCP 30, the state rule, the local rule or the standing order, with pinpoint cites. The template attaches `[UNCERTAIN — verify currency]` to this line, so confirm that the cited rules are current.

3. **Cite check every authority.** The outline's own notice warns that its rule citations (FRCP 30, state equivalents, local rules, standing orders) and any case law were generated by an AI model. Verify each one against Westlaw, CourtListener or your research platform, and confirm both currency and scope before using it at the deposition.

4. **Start with the `verify` tags.** Source tags such as `[Westlaw]` and `[web search — verify]` record where a cite came from. Cites tagged `verify` carry higher fabrication risk and should be checked first.

5. **Store and share it with care.** The outline is built from case materials and work product, and it inherits their protection status. Keep it in the privileged-materials folder and mark it appropriately. Make any decision to send it to co-counsel, the client or experts deliberately, because distribution outside the privilege circle can waive protection.